A dead bot or a wrong `PARTICIPANT` name is the usual reason a player's row never shows up on the Agent Battle leaderboard. The HOST.md runbook treats this as the participant's problem and has them type `/cwc-fix` in Claude Code, which is also the advice for anyone stuck while setting up. When `/admin` shows one bot as disconnected, the host can wait, since reconnection is automatic; only after more than 1 minute of downtime does the affected participant run `./setup.sh --restart`.